**What format do entries in `allowedWorkspaceFolders` take?**

In Claude Desktop on third-party (3P), each entry in this managed allowlist of attachable folders is either a plain path string, such as `"~/Documents/Claude"`, or an object with up to three fields:

- `path` is the folder path. It is required, and subfolders are included.
- `mode` is `rw` (read/write, the default) or `ro` (read-only).
- `isDefaultSelected`, when `true`, shows the folder already selected on the new-task page and skips the trust prompt.

An object entry for a read-only folder looks like this:

```json
{"path": "/Volumes/Shared/Reference", "mode": "ro"}
```

Use the object form when you need a setting beyond the path itself.